# Troubleshooting: my server has `status` set to `"deleted"` in the MCP Registry

**Symptom.** You published a Model Context Protocol server to the official MCP Registry at `registry.modelcontextprotocol.io` (in preview). The MCP Registry API still returns its metadata, but `status` reads `"deleted"`.

**What it means.** This is how a moderation removal looks. The registry changes `status` to `"deleted"` and leaves the metadata reachable through the API. Aggregators, the services that index registry data, may then drop the server from their indexes. Metadata is overwritten or erased only in extreme cases, for example when the metadata is itself unlawful.

**Causes to check.** Besides illegal content and malware, two removal criteria deserve a look.

1. *The server does not function.* Non-functioning servers are removed. Bugs and low quality are not removal criteria, so the question is whether the server works at all.
2. *The server counts as spam.* The registry removes spam, particularly mass-created servers that disrupt it. Ask whether you submitted one server repeatedly under different names, whether the server does nothing except return a fixed response with marketing copy, or whether its description is packed with marketing copy while the implementation is unrelated.

**If the removal looks mistaken.** Appeal by opening an issue on the GitHub repository at https://github.com/modelcontextprotocol/registry. Include two things: the name of the server, and your reasons for believing it does not meet the criteria for removal. A server that works despite a few known bugs, for instance, has a direct argument, since buggy servers are on the list of things the registry does not remove.